**How do I get hold of the object that controls captions in the Zoom Meeting SDK for Windows?**

Ask your `IMeetingService` for it. The captions example in the Zoom plugin (`partner-built/zoom-plugin` in Anthropic's `knowledge-work-plugins` repository) calls `GetMeetingClosedCaptionController()`, which returns an `IClosedCaptionController*`. That interface handles both manual closed captions and live transcription. The example stores the pointer in a global variable and tests it for null before doing anything else. When the pointer is missing, it prints an error and returns, so caption initialization goes no further.

```cpp
IClosedCaptionController* g_captionController = nullptr;

void initializeCaptions(IMeetingService* meetingService) {
    g_captionController = meetingService->GetMeetingClosedCaptionController();
    if (!g_captionController) {
        std::cerr << "Failed to get caption controller" << std::endl;
        return;
    }
    // create and set the event listener next
}
```